Exceeding the legal thresholds is the trigger that Japanese customers of Claude in Amazon Bedrock should know about, and FY2026 is the soonest that its effect applies. Passing those thresholds makes Anthropic a Japanese Consumption Taxpayer. After Anthropic gains that status, and no earlier than as of FY2026, the company will register for Japanese Consumption Tax.